# Worked example: a first thread with Claude Tag

Priya's team plans its newsletter in a Slack channel, and a teammate has just added Claude to it. The team uses Claude Tag, in which Claude is a member of the Slack workspace. Priya wants to know whether it works.

**The test question.** She tags Claude and asks, "Which topics did we pick for the next issue?" A short question about the channel's recent work is the right test, because Claude has read the channel before it answers and should be able to use what people posted there.

**Judging the answer.** Claude replies in the thread and lists the topics that the team settled on in earlier messages. Priya now has both signs of success: a reply arrived in the channel, and it drew on something already posted.

**Adding context.** One topic was dropped in a hallway conversation that never reached Slack. Priya writes in the thread, "We cut the hiring story, so leave it out." She does not tag Claude this time. Every reply in that thread is read by Claude without a new tag, which makes the thread the place to supply missing context or to change direction.

**Looking beyond the messages.** Claude is not limited to the channel's posts, since it can also use the tools connected to the channel it is working in.

**Finding the settings.** Priya notices Configure under Claude's reply. That option appears beneath each reply from Claude, and she selects it to open the channel's settings.